**Folder access prompts for cloud Cowork tasks**

The folder access prompt, in which Claude Desktop asks about access to a folder, was updated for cloud Cowork tasks in v1.24012.0 on 2026-07-21. After the change, the prompt noted that files Claude uses leave the user's device and are processed on Anthropic's servers. The update concerned Cowork tasks that run in the cloud.